**When a replay drops more thinking than production logs predicted**

A team logs mismatches from live Claude API traffic in a record-only pass, then replays conversations with `drop_block` set and finds more thinking blocks removed than the logs showed. The two results do not conflict. The logged items, `thinking_mismatch_allowed` entries, come from requests with the preserved-thinking header and no `drop_block`/`error` value, and they give only a lower bound. Running that pass first still helps, since it locates history edits without changing model input. It cannot run this way on default-enforcing models like Claude Fable 5.2, which return a 400.